**Is the version header required?**

Oskar maintains a small HTTP wrapper that his fintech team uses for administrative calls to the Claude API. He is adding a function that permanently switches off an API key, and his wrapper makes him mark each header as mandatory or optional. He wonders how to treat the version header.

For Revoke API Key, the beta organization endpoint at `POST /v1/organizations/api_keys/{api_key_id}/revoke`, the `anthropic-version` header is an optional string. Oskar marks it optional in his wrapper. When he does send it, he follows the example request, which sets it like this:

```
-H 'anthropic-version: 2026-10-21'
```

The value is passed as a plain string, `2026-10-21`. He adds a comment to the function warning teammates that a successful call is permanent, because a revoked key cannot be turned back on.